# Effort levels compared for JSON reasoning tasks on Claude Sonnet 5.5

Some requests ask for a JSON answer that takes a few steps to reach, such as totaling figures from a document, applying a rule or ranking items. Claude Sonnet 5.5 often answers these without thinking first, and the right remedy depends on how the JSON is requested. This page covers structured outputs on the Claude API, where the response text is JSON matching your schema. It assumes adaptive thinking. "The line" means this sentence at the end of the system prompt:

```text
Think the problem through before you answer.
```

**`low` and `medium`.** Skipped thinking is most common here. The line raises accuracy, but not to the level that `high` reaches, and it adds more output tokens than it does at `high`. Occasionally the model thinks until it reaches `max_tokens`.

**`high`.** With the line, accuracy comes close to `xhigh` for a modest rise in output tokens. Thinking up to the token limit almost never occurs from this level upward.

**`xhigh`.** Accuracy on these tasks is highest at this level, even without the line. Output token use is greater than at `high`.

**At any level.** A response with `stop_reason: "max_tokens"` counts as failed and gets retried, including when its text holds valid JSON.

**Limits on the other thinking setting.** `thinking: {"type": "between_tools"}`, which removes up-front thinking, returns a 400 error at `xhigh` or `max`. It returns the same error when a per-message `output_config.effort` (beta) differs from the level in effect. Raising effort for one hard turn therefore requires adaptive thinking.